Before wiring a pull-request autofix bot to a live model, its developer wants a realistic sample of an edit request to test the patching code against. A good fixture is a `str_replace` input from the Claude API's text editor tool (`str_replace_based_edit_tool`), the command with which Claude swaps one string in a file for another. This one adds the colon missing from a Python `for` line:

```json
{
  "command": "str_replace",
  "path": "primes.py",
  "old_str": "for num in range(2, limit + 1)",
  "new_str": "for num in range(2, limit + 1):"
}
```

`path` names the file, `old_str` is the faulty text, and `new_str` is the same text with `:` appended. In a real response, this object is the `input` of a `tool_use` block. The test file must contain `old_str` exactly, because the match includes whitespace and indentation.